Minutes after a banker's call about a packaging company for sale, a private equity partner wants a rough sense of what the fund might earn, and wonders how to phrase the request to Claude.

With the returns-analysis skill from Anthropic's anthropics/financial-services repository in place, ordinary deal talk matches the skill's triggers. Its description lists these phrases: "returns analysis", "IRR sensitivity", "MOIC table", "what's the return at", "model the returns" and "back of the envelope". IRR is internal rate of return, and MOIC is the multiple on invested capital.

The skill is meant for three jobs: sizing up a deal, stress-testing assumptions, and preparing returns exhibits for the investment committee (IC). The partner's first look falls under sizing up a deal, so a message such as "what's the return at an 8x entry?" contains one of the listed phrases.